**SDK-side features and their release status on Google Cloud**

SDK-side features on Claude Models on Google Cloud (Anthropic managed), the Anthropic-run Claude API reached through a Google Cloud project, split into two sets by status.

In beta: the tool runner, the tool runner compaction helper, memory tool helpers, client-side MCP helpers, client-side fallback, and the browser and computer use SDK toolsets.

Without a beta label: SDK middleware, SDK tracing and typed structured output helpers.